**Beginner question: I called `client.Messages.Batches.List` in C# and got back a "page." How do I loop over everything as if it were one long list?**

Call `Paginate` on that page. List methods in the Anthropic C# SDK return their results in pages, and `Paginate` walks item by item across all of them, fetching further pages from the Claude API automatically when they're needed. It returns an `IAsyncEnumerable`, the .NET interface for asynchronous sequences, so you consume it with `await foreach`:

```csharp
var page = await client.Messages.Batches.List(parameters);
await foreach (var item in page.Paginate())
{
    Console.WriteLine(item);
}
```

The `parameters` variable is the `Params` object for the list request. You don't write any next-page logic with this approach. For control over when each page is requested, use `Items`, `HasNext` and `Next` instead.